**Q: I thought `allowed_domains` let me point Claude's web search at any site I like. Why did the API reject my list?**

The list can't include a domain that the tools aren't allowed to use for the request. When the `allowed_domains` list of a web search or web fetch tool contains such a domain, the Claude Messages API (`POST /v1/messages`) responds with HTTP 400 and the code `domain_not_allowed`.

You don't have to guess which entry caused it. The error has a `domains` field that lists the offending entries. Remove those entries from `allowed_domains`, then retry. The same code and the same fix apply to both the web search tool and the web fetch tool.